**Q: We run Infor M3. Which identifiers does Claude for Manufacturing's `data-consolidate` skill treat our ERP as authoritative for?**

Four of the skill's six join keys have the ERP (enterprise resource planning system) as their source of truth:

- **Part number** links product, production, quality and purchasing. The reference is the ERP item master, in NetSuite or Infor M3.
- **Production work order number** links production run, output, quality results and cost. In Infor M3 it is the manufacturing order number.
- **Sales order number** links customer commitment, production and shipping. In Infor M3 it is the customer order number.
- **Supplier ID / vendor number** links purchase orders, incoming material and supplier quality.

The other two keys, lot/batch number and asset ID, have sources of truth outside the ERP.